**Code review: a stock price tool for the Claude API**

This JSON definition was submitted for the `tools` array of a Messages API request:

```json
{
  "name": "get stock.price",
  "description": "Gets a price.",
  "input_schema": {
    "type": "object",
    "properties": { "ticker": { "type": "string" } },
    "required": ["ticker"]
  }
}
```

**The name is invalid.** Tool names have to match `^[a-zA-Z0-9_-]{1,128}$`. The space and the period fall outside that set of letters, digits, underscores and hyphens. Rename it `get_stock_price`, well under the 128-character limit.

**The description is far too thin.** Nothing affects tool performance more than a very detailed description. It needs to say what the tool does, when to use it and when not to, how each parameter changes the behavior, and where the limits are.

**Strict tool use would help.** Adding `"strict": true` to the definition makes every completed call conform to `input_schema`.

**Examples aren't needed yet.** The `input_examples` field, an array of schema-valid example inputs, is aimed at complex tools: nested objects, optional parameters or inputs where format matters. Reconsider it if the schema grows.

The revised version:

```json
{
  "name": "get_stock_price",
  "description": "Retrieves the current stock price for a given ticker symbol. The ticker symbol must be a valid symbol for a publicly traded company on a major US stock exchange like NYSE or NASDAQ. The tool will return the latest trade price in USD. It should be used when the user asks about the current or most recent price of a specific stock. It will not provide any other information about the stock or company.",
  "strict": true,
  "input_schema": {
    "type": "object",
    "properties": {
      "ticker": {
        "type": "string",
        "description": "The stock ticker symbol, e.g. AAPL for Apple Inc."
      }
    },
    "required": ["ticker"],
    "additionalProperties": false
  }
}
```